**Q: Our data skill covers finance, sales, product and marketing. I figured one big reference file for all four would be best. Is it?**

The skill-creator skill in Anthropic's financial-services repository recommends otherwise. Its second progressive disclosure pattern, "Domain-specific organization," splits content by domain to avoid loading irrelevant context. In its BigQuery example, SKILL.md provides overview and navigation, and a `reference/` folder holds finance.md, sales.md, product.md and marketing.md. A question about sales metrics means only sales.md is read. Skills that support several frameworks or variants get organized by variant in the same way. The guide's cloud-deploy example keeps aws.md, gcp.md and azure.md under `references/`, and only aws.md is read when the user chooses AWS.